**Comparison: finding waste and designing it out in the process-optimization skill**

Two adjacent steps in the `process-optimization` skill of Anthropic's Operations plugin each contain five items. Identify Waste is diagnostic, and it names what is wrong with a business process. Design Future State is prescriptive, and it tells Claude what to change.

The five kinds of waste are these:

- **Waiting** is time lost in queues or while approvals are pending.
- **Rework** consists of steps that fail and have to be done again.
- **Handoffs** are listed because, in the skill's words, "Each handoff is a potential point of failure or delay".
- **Over-processing** means steps that add no value.
- **Manual work** means tasks that could be automated.

The five design instructions are to eliminate unnecessary steps, to automate where possible, to reduce handoffs, to parallelize independent steps, and to add checkpoints rather than gates.

The skill presents the two lists separately and does not pair their items, but three correspondences are visible in the wording. Over-processing lines up with eliminating unnecessary steps, manual work with automation, and handoffs with reducing handoffs.

The instructions also differ in their qualifiers. Unnecessary steps are to be eliminated, while handoffs are to be reduced. Automation applies "where possible", and parallel running applies to steps that are independent. Only one instruction adds something to the process, and it is written as "Add checkpoints (not gates)".